`Metadata` on `anthropic.BetaVaultNewParams` is a `map[string]string` that the Go SDK sends when it creates a Claude Managed Agents vault, the container for MCP server credentials. An entry such as `"external_user_id": "usr_abc123"` links the vault to a user ID from the developer's own system. Next to it, `DisplayName` labels the vault, for instance with that end user's name.

```go
vault, err := client.Beta.Vaults.New(ctx, anthropic.BetaVaultNewParams{
    DisplayName: "Alice",
    Metadata:    map[string]string{"external_user_id": "usr_abc123"},
})
```